**We upgraded a tagged project, and now part of its spend has no cost code. What decides whether the tag carries over in reports?**

It depends on whether the upgrade copied the tags. Upgrading a classic project, which bundles chats, creates a project with a `chan_` ID, while the classic project keeps its `claude_proj_` ID. In a report by project tag from the Claude Platform Usage and Cost Analytics API (beta, header `analytics-usage-cost-2026-08-24`), there are two outcomes.

If the upgrade copied the classic project's tags, usage under both IDs appears under the same tag value until a tag changes on one of them. If it didn't copy them, usage under the `chan_` ID from before a tag is set on that ID has no tag value.